"Create-only" describes when a Claude Managed Agents session can receive a session budget, its hard spend cap: at creation and at no later time. If a session was created without a budget, a request that adds one returns a 400. For a session that does have a budget, updates accept exactly two changes. One is changing the cap to a new value, and the other is removing the budget altogether.